Claude answered the test question about pallet locations, yet the new containers at a flooring distributor logged nothing about it. The developer suspects the update is broken.

It may simply be that the old containers answered. During a no-gap change to an MCP tunnel in Claude Enterprise, two Docker Compose projects run on the host, and either one can take a member's call once the new tunnel client connects. A correct answer therefore doesn't show that the new project handled it.

Keep making tool calls from Claude and check the new project's own proxy log, with its name in `NEW`:

```bash
docker compose -p "${NEW:?}" logs mcp-proxy
```

The test passes when this log shows `request completed` with status `200` or `202` and no call has failed. If any call fails, leave the first project running, run `docker compose -p "${NEW:?}" down`, and undo or correct the edit immediately.